# A review policy written as a system prompt

The fraud-review agent in the Claude Cookbook, built on Claude Managed Agents and MongoDB Atlas (published June 22, 2026), receives its procedure through the system prompt. The prompt prescribes the same sequence for every transaction. The agent reads the record with `get_transaction`, validates the AP2 mandate chain with `verify_mandates`, fetches decided precedents with `hybrid_search_similar_frauds`, and runs `detect_fraud_ring` on the sender's `account_number`. It then weighs the precedents, the ring signal, the amount and its confidence, and makes exactly one terminal call: `escalate` or `record_decision`.

One exit comes early. The AP2 mandates are Checkout and Payment Mandate JWTs, checked for signature, constraints and double-spend. A result of `valid=false`, `constraints_satisfied=false` or `double_spend_detected=true` is a hard gate, and the prompt directs an immediate `record_decision` with `decision="reject"` and no further steps for that transaction.

For transactions that pass the gate, four conditions each make `escalate` mandatory:

- The amount is a structuring amount, $4,900-$4,999.
- The amount is high-value (>= $50,000) and the agent would otherwise approve it.
- `detect_fraud_ring` reports `suspicious_patterns`.
- The agent's confidence is medium, ~75-85.

An escalation carries a `recommended_decision` and a short reason. A clear-cut case that matches none of the four is recorded directly as approve or reject.

Escalation does not end the work on a case. Once the human's verdict arrives, the agent is told to call `record_decision` with that verdict, `escalated=true`, and `recommended_decision` set to what it had recommended. The host application's handler then stores `reviewed_by` as "human" for escalated cases and "agent" for all others.